With no way to show a pop-up and no verdicts supplied, a business-rule review in Claude Code's code-modernization plugin is meant to end with all rules unreviewed and a statement to that effect; Claude is instructed not to guess. This applies to a headless run that lacks both the AskUserQuestion tool and typed verdicts. A person who already knows an answer can put it in the request, as in `RULE-004 wrong: it truncates on purpose`, and it is saved as written without a pop-up for that rule. Both rules come from the `modernize-review` command.